# Reading the supported model list by family

Claude Managed Agents supports 20 model IDs. The feature is in beta, with the beta header value `managed-agents-2026-04-01`, and it is offered in beta on four platforms: the Claude API, Amazon Bedrock, Claude Platform on AWS, and Claude Models on Google Cloud (Anthropic managed). Grouping the IDs by family makes the list easier to remember.

| Family | 5-series IDs | 4-series IDs |
| --- | --- | --- |
| Fable | `claude-fable-5`, `claude-fable-5-1`, `claude-fable-5-2` | none |
| Mythos | `claude-mythos-5`, `claude-mythos-5-1`, `claude-mythos-5-2` | none |
| Opus | `claude-opus-5`, `claude-opus-5-5`, `claude-opus-5-6` | `claude-opus-4-8`, `claude-opus-4-7`, `claude-opus-4-6`, `claude-opus-4-5-20251101` |
| Sonnet | `claude-sonnet-5`, `claude-sonnet-5-5`, `claude-sonnet-5-6` | `claude-sonnet-4-6` |
| Haiku | `claude-haiku-5-5` | `claude-haiku-4-5-20251001` |

The table holds 19 IDs. The twentieth, `claude-mythos-preview`, carries no version number.

Several patterns stand out. Fable and Mythos share the suffixes `-5`, `-5-1` and `-5-2`, while Opus and Sonnet share `-5`, `-5-5` and `-5-6`. Mixing the two patterns yields IDs that are not on the list. Haiku has exactly one entry in each series. Opus has the longest reach into the 4 series, with four entries against one each for Sonnet and Haiku.

Only two IDs end in a date, and both are 4.5 models: Opus 4.5 with `20251101` and Haiku 4.5 with `20251001`. The two dates differ by one digit, so copy them instead of typing them from memory.